Finding the Pareto-optimal configuration of an agent, judged on its pass rate and its cost per task, is the goal of one notebook in anthropics/claude-cookbooks. The method is to take an agent through a checklist for optimizing cost while measuring those two figures. That notebook is `cost_optimization/cost_optimization.ipynb`, which the Claude Cookbooks README lists as Cost optimization.